**Other paths on a tunneled host and port are reachable too**

Suppose an internal host serves an MCP endpoint at `/mcp` and other paths on the same port. Once that host and port are mapped to a name in a Claude Enterprise MCP tunnel, all of those paths are open to Claude, and to whichever processes can reach the proxy in the tunnel stack. The mapping is called a route, and its internal URL has the form `scheme://host:port` with no path. Review what the port serves before adding the route.